After seeing in Microsoft Clarity that visitors as a group seem to pass over a pricing table, a UX researcher at an accounting software firm proposes a new layout. His manager wants a proper test before the change goes to everyone. The clarity-experiment-design skill covers the step from observation to test, and it comes in Automations.app's Microsoft Clarity Skills plugin in the Claude marketplace.

The listing states that the skill designs a controlled UX experiment from Clarity aggregate observations, with explicit outcomes, sample assumptions and guardrails. The researcher's combined observations about the pricing table are the starting material. The resulting design spells out three things that his manager can review: the outcomes that the experiment measures, the assumptions made about the sample, and the guardrails set for the experiment.